Omar is building a dashboard that colors each laptop green, yellow or red during his company's move of Claude Desktop from a cloud provider to Claude Enterprise. He needs a reliable value to drive the colors.

Each entry in `history-import-status.json`, the per-user status file from Claude Desktop 4.16336.0 and later, has a `state`:

- `complete`: every step that applies on this computer has run. `completedAt` records when Claude first found it complete.
- `in_progress`: the steps not yet run are listed in `pending`.
- `nothing_to_copy`: there is nothing to migrate, the steps left in `pending` won't run, and `reason` explains why.
- `unknown`: Claude can't read its own record of the migration and stops it for this user. Omar should ask the Anthropic account team.

An entry counts as finished at `complete` or `nothing_to_copy`. A finished entry can change later, for example after a Claude Desktop update.